**Cache invalidation in Claude prompt caching**

Cache invalidation in the Claude API follows from one rule: prompt caching compares the prefix, the leading part of the request, byte for byte. A change of even one byte, at any position in that prefix, invalidates everything after the point of change. This is the feature's main pitfall. Typical silent causes are `datetime.now()` or a UUID in the system prompt, unsorted `json.dumps()` output, and a tool set that varies between calls. A `cache_read_input_tokens` value of zero across repeated requests that should share a prefix signals that one is present.